**Claude sometimes writes one giant search loop in the code sandbox and it times out. Does the code execution tool version make any difference?**

It does. On the Messages API, the `code_execution_20260521` version uses a tool prompt that discloses the sandbox's per-cell wall-clock limit, meaning the maximum real time a single cell of code may run. Knowing that limit, Claude breaks long-running searches into shorter cells instead of writing one big loop that times out. The June 25, 2026 Claude Cookbook agentic search harness, which runs `claude-sonnet-5-5` from Python, selects this version:

```python
{"type": "code_execution_20260521", "name": "code_execution"}
```

That harness also puts the same version string in the `allowed_callers` list of its `web_search` and `web_fetch` tools.